**The newest model is blocked but an older one in the family is allowed**

Suppose an organization restricts the newest version of a model family and permits an older one. On the Anthropic API and Claude Platform on AWS, Claude Code v2.1.205 and later resolves a request for that family to the newest permitted version, which the substitution notice names. Rejection happens only if the whole family is restricted. Earlier Claude Code versions substituted or rejected the request by looking at the newest version only. This behavior belongs to the model family aliases `opus`, `sonnet`, `haiku`, and `fable`, as used in `/model <alias>`.